The invoice for a translation agency's Claude Managed Agents coding sessions does not line up with the per-attempt dollar amounts in Anthropic's subagent benchmark, such as $4.78 USD for Claude Opus 5.5 alone at `medium` effort. Before concluding that something is wrong, the developer should compare on the same basis.

In that October 2026 benchmark, costs are token costs at list prices with 5-minute prompt caching. Each request is priced on its own prompt length under long context pricing, so the calculation goes request by request. Session runtime is excluded, which means the fair comparison is with the token portion of the agency's spend.

Thinking also matters. The evaluation set no thinking option for Claude Opus 5.5 or its Claude Haiku 5.5 subagents, so thinking ran at its default: on, with the model choosing when to think.